**Names and identifiers in a Claude Enterprise MCP tunnel deployment**

Operating an MCP tunnel in Claude Enterprise involves several kinds of name, and they belong to different parts of the work. Sorting them by origin tells an operator what kind of task a problem calls for.

Some names describe the network. Hostnames are among a tunnel's network requirements, together with ports and the settings for a forward proxy. Those three items are what a network team needs to hear about when a tunnel is planned.

Other identifiers describe the software. Releases for Claude Enterprise MCP tunnels come with versions and digests, so a question about which release is deployed is a question about those two labels.

A third kind is saved during setup. If the domain or the ID that setup recorded turns out to be wrong, the remedy is a correction to that stored value.

Expiry is a different matter, and it concerns credentials, not names. Requests through a tunnel fail when any of three credentials expires:

- The connect token lets a tunnel client connect and receive the tunnel's requests, and it lasts 90, 180 or 365 days.
- The server certificate identifies your proxy to Anthropic, and it lasts 90 days.
- The certificate authority (CA) signs the server certificate, and it lasts 5 years.

Those certificate lifetimes assume that the tunnel stack's setup component created the certificates. With your own certificates the upkeep differs. An expired connect token is handled by having an Owner or Primary Owner create a new one in claude.ai and then replacing the old token.